An organization running Claude Managed Agents can ask which session ran up a cost, which environment it ran in, or which deployment launched it. The beta cost endpoint of the Claude API answers these through the `session_id`, `environment_id` and `deployment_id` dimensions respectively, and it fills each one only if it appears in `group_by[]`. Usage that happened outside a managed session shows null for all of them. A session that no deployment started also has a null `deployment_id`.

```bash
curl -G https://api.anthropic.com/v1/organizations/analytics/cost \
    -H 'anthropic-version: 2026-10-21' \
    -H 'anthropic-beta: analytics-usage-cost-2026-08-24' \
    -H "Authorization: Bearer $ANTHROPIC_API_KEY" \
    -d 'starting_at=2026-09-01T00:00:00Z' \
    -d 'group_by[]=deployment_id'
```